The summary inside a Claude message thread's `compaction` block, written by beta threshold compaction (`compact-2026-01-12`) at the token trigger, spans the entire conversation. That includes new messages in the triggering request, such as `tool_result` blocks, so the new thread doesn't need them again. Recent turns can still be kept verbatim: place them after the `assistant` message with the block and finish on a `user` message. On models with preserved thinking, omit `thinking` and `redacted_thinking` blocks from those turns. Availability covers the Claude API, Claude Platform on AWS, and Claude in Microsoft Foundry.